# Briefing: how /math-proof:siege handles failed and interrupted steps

`/math-proof:siege`, a skill in the math-proof plugin for Claude Code, runs for hours through rounds of sub-agents. In each round a judge plans self-contained questions called queries, and a wave of workers answers them. The skill sets limits on how often a failed step is repeated.

**A rejected plan.** After each plan, the bookkeeping script ledger.py prints a verdict. `RETRY: <correction>` sends the plan step back to a new judge launch as the next attempt, and the text after "RETRY: " is placed as the opening paragraph of the brief. The check then runs again with the attempt number increased by one.

**Three failed plans.** The verdict `TAIL: <reason>` ends the round loop, and the run moves to the proof tail, where proof.md is drafted. One exception applies. If the run directory has no summary.md and not a single .answer.md or .partial.md file, there is nothing to draft from, and the skill stops and reports.

**Unanswered queries.** A wave launches one worker per query file in a single message. The worker type is `math-proof-worker` before the escalation round ESC_ROUND and `math-proof-worker-deep` from that round on. Queries left unanswered are re-run one time, and then the FLOOR stop rule applies. The floor is the fewest queries of the wave that may come back answered or partial.

**A wave cut off by a stopped session.** On resuming, the skill starts with the script's `answers` command on the wave's query stems and launches workers only for queries not reported answered. That launch is treated as the first of the wave, which leaves the one re-run available.